**I've had `teammateDefaultModel` in my Claude Code settings for ages, but my agent team teammates aren't using that model anymore. Is my syntax wrong?**

Syntax isn't the problem. `teammateDefaultModel` was removed in Claude Code v2.1.234, and Claude Code ignores a value left behind in your settings. To choose the model for teammates in an agent team (an experimental feature), name it in your prompt to the lead session instead:

```text
Spawn 4 teammates to refactor these modules in parallel. Use Sonnet for
each teammate.
```

If the prompt names no model, Claude Code moves on to the `model` of the subagent definition the teammate was spawned from, then `CLAUDE_CODE_SUBAGENT_MODEL` when it isn't `inherit`, and finally the lead's current model.